Better handling of ambiguity than Opus 4.6, much greater skill at finding bugs and reviewing code, more reliable carrying of context across sessions, and the ability to reason through ambiguous tasks with less direction: Anthropic credited these strengths to one model in April 2026. That model was Claude Opus 4.7. Anthropic's article of April 16, 2026, titled "Best practices for using Claude Opus 4.7 with Claude Code", called it the company's strongest generally available model so far for coding, enterprise workflows and long-running agentic tasks.